Someone who wants to search for members of the Nazi Party, also known by its abbreviation NSDAP, from within Claude can find a plugin for that job in the Claude marketplace on claude.com. It can be added to Claude from its marketplace page. The plugin carries the name of DER SPIEGEL in its title and is listed as "NSDAP Archiv - DER SPIEGEL".